Remote experts sometimes need to see what staff on site are seeing. One Android scenario for the Zoom Video SDK addresses this by having the on-site staff share a camera feed to those experts, with the event timeline used to capture optional snapshots and logging. The partner-built Zoom plugin for Claude, in the anthropics/knowledge-work-plugins GitHub repository, lists it in its video-sdk skill under the title "Field operations collaboration."